Commercial performance for a period can be viewed on a single page that also refers to the intake record and the quote for an inquiry, carrying both by reference. Creating it involves no write to a system of any kind: it is simply an artifact to be placed. In the Claude for Manufacturing plugin this is the Sales command-center page, produced by the rfq-to-quote skill alongside the documents from its member skills.